The `env` setting in Claude Code sets environment variables, and on Windows release 2.1.285 limited what it can do from project and local settings. In those two places, `env` no longer sets `ALLUSERSPROFILE`, `SystemDrive`, or the `CommonProgramFiles` variables. Anyone who needs to set them should do so in user settings or managed settings instead.